**Passing a literal `--cli` argument to your own MCP server**

A Model Context Protocol (MCP) server may take an argument spelled `--cli`, the same as one of the MCP Inspector's mode flags. It can be passed without a clash:

```bash
mcp-inspector --cli node server.js --cli
```

The Inspector runs in CLI mode because of the first `--cli`, while the last one goes to `server.js`. The token `node` is not `--web`, `--cli` or `--tui`, so it ends launcher parsing, and the rest is handed to the client as written. This follows from a rule of the `mcp-inspector` launcher: mode flags count only at the front of the command line.